**Usable, cut off, or missing: three summary outcomes**

A summary request under server-side compaction (Claude API beta, header `compact-2026-09-04`) can end in three ways. The summary may be ready to use, which is signaled by a `stop_reason` of `"compaction"`. It may have been cut off, shown by `"max_tokens"`, and the fix is to repeat the request with a higher `max_tokens` value. With any other `stop_reason`, keep the conversation history unchanged and try for a summary once the next response has arrived.